**Keep the stored CA, then pick the right rerun procedure**

Deleting state ahead of a retry can remove a certificate authority (CA) that is already on a Claude Enterprise MCP tunnel and that setup would have kept. That CA can live in `data/` on Docker Compose, or in the `mcp-tunnel` Secret on Helm and Argo CD, so neither should be removed. Then ask whether setup needs a token, as it does to add its CA. When it does and no valid one is available, the procedure to follow is "Run setup with a new token."